Predicting failures in cellular networks and reducing the alert noise that reaches operations teams are the two jobs Claude is given in one telecom system. That system is UST IntelliOps, offered by the digital transformation company UST. It appears in claude.com's customer story about UST as the telecom example of how the company now embeds Claude into what it builds and runs for clients.